A beekeeping logbook app answers questions about hive inspections without errors, but the call its developer added this morning to manage Skills comes back with HTTP 403. Both calls use the same short-lived token, obtained by trading the hosting platform's signed JWT for Anthropic credentials.

That trade is Workload Identity Federation, and the first thing to check is the `oauth_scope` on the federation rule that minted the token. The scope fixes which Claude API endpoints the access token may call, and a request to an endpoint outside it returns HTTP 403.

The response from `POST /v1/oauth/token` includes a `scope` field showing what the matched rule granted. If it reads `workspace:inference`, the token reaches Messages, Models and the OpenAI-compatible chat endpoint, and Skills is out of range. A rule scoped to `workspace:developer` includes Skills in the rule's workspace.